On Claude Platform on AWS, the Messages API lists compaction and preserved thinking with Beta status for four model families. Fable is represented by Claude Fable 5.2 and Claude Fable 5.1, Opus by Claude Opus 5.6 and Claude Opus 5.5, Sonnet by Claude Sonnet 5.6 and Claude Sonnet 5.5, and Haiku by Claude Haiku 5.5 alone. With these models, thinking blocks in turns that follow an API-written summary can stay valid, provided the feature's conditions are met. No Claude Mythos model is on this list.